**Decision guide: on-device model or Claude in an Apple Foundation Models app**

An app built on Apple's Foundation Models framework can use Apple's on-device model, and with a Swift package that Anthropic announced in beta it can also call Claude. The package adds Claude to the framework as a server-side `LanguageModel`, in contrast to Apple's model, which runs on the device. Three questions help in planning how an app uses the two.

**1. Does the app target a listed platform?** Anthropic states that the package works on iOS 27, iPadOS 27, macOS 27, visionOS 27, and watchOS 27. It is a beta release, so check that a beta package suits the project.

**2. Is the task quick and local?** If so, it can stay on the device. Anthropic describes the package as letting an app keep such tasks there.

**3. Does the request need more than that?** Anthropic names four needs for which an app can hand a request off to Claude:

- multi-step reasoning
- code generation
- web search
- code execution

For example, a request that depends on searching the web matches the third item, and a request to write and then run a piece of code matches the second and fourth.

**What stays the same on either path.** The choice of model does not change the API. Claude is called through `LanguageModelSession`, the same API that a developer uses for Apple's on-device model.